**Identifying the tier in math-olympiad**

The math-olympiad skill has different default parameters for Haiku, Sonnet and Opus, so the orchestrating session needs to know which model it is. If it doesn't know, the skill tells it to default to the Sonnet configuration. Its file `model_tier_defaults.md` also suggests what it calls a reasonable heuristic: ask the model to self-identify in its first response, then match `haiku`, `sonnet` or `opus` in the output. The skill is a Claude Code plugin for competition math in anthropics/claude-plugins-official.